Rahul Sengottuvelu, Chief Technology Officer at Ramp, described his company's planning horizon for AI work in Office Hours with Boris Cherny: "We've tried to build for what comes three to six months down the line, because when you're building for what's available today, it might already be too late by the time you ship." He framed it as something Ramp has tried to do, and the remark matches the episode's title, "Building for the model that doesn't exist yet."